**Q: What kind of task suits a long unattended run in Claude Code? I'd like a concrete example from an engineering team.**

Tasks with a clear, measurable signal suit it, judging by Nuro's experience as Anthropic reported it on August 7, 2026. Kai Zhou's team uses auto mode, where a classifier screens actions instead of a person approving each command, to power long-running research agents. They hill-climb the evaluation metrics behind Nuro's autonomous-driving stack. Overnight, an agent can study false negatives flagged by the evaluation suite, draft a proposal, run experiments and keep iterating on the results. The approach extends to any task with a clear evaluation method, because the metric itself tells the agent whether it is improving or regressing. Another Nuro team uses it to shrink the memory footprint of a specific binary.